**Three different tool event types come through my Claude Managed Agents stream in Python. Which field tells me whether I have to act on one?**

Read `evaluated_permission`. On `agent.tool_use` and `agent.mcp_tool_use` events, the value `"ask"` means that the call is paused and the session wants your decision, which you send as a `user.tool_confirmation` event:

```python
if (event.type == "agent.tool_use" or event.type == "agent.mcp_tool_use") and event.evaluated_permission == "ask":
    ...  # send user.tool_confirmation with "allow" or "deny"
```

On an `agent.custom_tool_use` event, where the tool is one that your own code implements, the same field decides whether you run it. The arrival of the event is therefore not permission in itself: check `evaluated_permission` before executing anything. When nobody is watching the run, answer paused calls with `"deny"`.